Keeping all of a Zoom meeting's AI-generated content in one record means gathering its summary, its transcript and its AI Companion conversation archives. The Zoom plugin's AI Companion guide (anthropics/knowledge-work-plugins) requests the three concurrently through `Promise.all`, then writes them to a compliance store, with the archives under `aiConversations`, the meeting ID, and the current time as `archivedAt`. The function is `archiveMeetingAIContent`, and the pattern's name is Compliance Archival.

```javascript
const [summary, transcript, archives] = await Promise.all([
  getMeetingSummary(meetingId),
  getMeetingTranscript(meetingId),
  getConversationArchives(meetingId)
]);

await complianceStore.save({
  meetingId,
  summary,
  transcript,
  aiConversations: archives,
  archivedAt: new Date()
});
```